**We set a spend limit on our Workspace in the Claude Console. Can a batch job go past it?**

It can, slightly. Jobs run through the Message Batches API, Claude Platform's asynchronous bulk-processing feature, might go a little over the spend limit configured for the Workspace in the Claude Console. The cause is the high throughput and concurrent processing of batches, where many requests are being worked on at the same time. For batch workloads, then, the configured limit is not an exact stopping point. If a budget has a firm ceiling, set the Workspace limit with some margin beneath it.